**Q: If I have the flag, the environment variable, and the setting for Claude Code's screen reader mode all in play, which one wins?**

Claude Code applies them in this order, from highest priority to lowest:

1. The `--ax-screen-reader` flag
2. The `CLAUDE_AX_SCREEN_READER` environment variable
3. The `axScreenReader` setting in your user settings file

For example, with `"axScreenReader": true` in your settings and `CLAUDE_AX_SCREEN_READER` set to `0` in your shell, the variable wins and the mode stays off. Run `claude --ax-screen-reader` from that same shell and the flag overrides the variable, so that session uses screen reader mode, the plain linear text output for tools such as VoiceOver and NVDA.